`ClientBuilder` is the type in the Anthropic Rust SDK (beta) for setting up a Claude API client in code. Where `Client::from_env()?` returns a client in one step, `ClientBuilder::from_env()` begins a chain: methods such as `api_key()` and `base_url()` add settings, and `.build()?` produces the client.

```rust
let client = ClientBuilder::from_env()
    .api_key("my-anthropic-api-key")
    .build()?;
```